Files API uploads on Claude Platform exist so that one file can serve many Messages API calls. The developer uploads it a single time, receives an ID, and places that ID as `file_id` in a content block of every request that needs the file. What disappears is the repeated upload. Billing for use remains: when a message uses the file, its content is charged as input tokens. The feature is unavailable on Amazon Bedrock and Google Vertex AI.